The Connector Query Guide is a reference file of the tax-season-organizer skill, part of Anthropic's small-business plugin in the GitHub repository anthropics/knowledge-work-plugins. It explains how to pull the right data from each connected tool for the skill's two modes. Quarterly mode works from profit and loss figures, and year-end mode gathers contractor payments for 1099s. Both modes deal with US federal tax, and the country check in the skill's Step 0 runs before any query in the guide.